# Design note: a release log built from Create Plugin Version responses

**Goal.** Our publishing job uploads Plugin versions with the Claude API's Create Plugin Version endpoint, and we want one log row per upload showing when it happened, who made it and what the scan found. The job depends on the Plugins API, which only Claude Enterprise organizations can use. It would not work for a Claude Platform (Claude Console) organization or for one with HIPAA readiness enabled.

**Input.** A successful call returns HTTP 200 with a JSON PluginVersion object. Its fields are `type` (always `"plugin_version"`), `id`, `plugin_id`, `display_name`, `description`, `manifest_version`, `release_notes`, `reach`, `components`, `content_scan`, `created_at` and `created_by`. The log draws on the last three.

| Column | Taken from | Sample value | Null case |
|---|---|---|---|
| Time | `created_at` | `2026-03-14T09:26:53.589793Z` | Typed as a plain string |
| Uploader | `created_by` | `user@example.com` | Uploader not recorded |
| Scan | `content_scan` | `warn` | Version not scanned |

**Time.** The value is an RFC 3339 timestamp, so we parse it with an RFC 3339 parser that handles fractional seconds like those in the sample.

**Uploader.** In a sample response, `created_by` contains `type: "user_actor"`, an `email_address` and a `user_id` such as `user_01WxYzAbCdEfGhJkMnPqRsTu`. The column is nullable, and we display "not recorded" for null.

**Scan.** We keep all three members seen in the sample, `{"assessment": "warn", "reason": "credential_exposure", "status": "completed"}`, so that the reason stays next to the assessment. A null scan is written as "not scanned".